**Q: How often did Asn-Gly-type motifs land in the binding interface of the binder-gauntlet reference proteins, and what if my design has one there?**

In the binder-gauntlet back-tests, the 15 references with a complex structure carried 31 Asn-Gly, Asn-Ser, Asp-Gly and Asp-Ser sites, and 4 of them (13%) sat in the binding interface. An interface residue is defined as one that loses at least 1 Å² of accessible surface when the partner is present. These motifs are labile, so the back-tests page says a design with such a site in its predicted interface has a modification risk that touches binding. Its advice is to stress-test those sites first, or to design them out while doing so is cheap.